Regulatory changes differ in how much attention they call for, so Anthropic's regulatory-legal plugin (in the claude-for-legal repository) distinguishes three levels: "notable", "report" and "digest only". One profile setting governs which level a change reaches, and the same setting filters what the feed sweep `/reg-feed-watcher` outputs. The plugin's profile calls that setting the materiality threshold.